# Worked example: estimating an uncached bill from recorded tokens

You can estimate what prompt caching saves on the Claude API without running a job twice. Take the token counts in each response's `usage` fields, charge every input token at the model's plain input price, and leave output tokens unchanged. Anthropic did this for a 20-issue triage job, using sessions with the 5-minute cache and no pauses.

**Claude Sonnet 5.5.** At list prices as of October 12, 2026, a session averaged $0.51 USD. Re-priced, it came to $3.70 USD. Dividing gives a factor of 7.3, an 86% saving.

**Claude Opus 5.5 at `medium` effort.** The amounts were $1.02 USD and $6.93 USD, a saving of 85%.

**A direct measurement.** Claude Sonnet 5 was actually run with caching off and on, at $3.36 USD and $0.57 USD a session, which is 83%.

**Sensitivity to price.** Billing Claude Sonnet 5.5's reads at its launch price of $0.20 USD per million tokens lowers the saving from 86% to 82%. Its lead over Claude Sonnet 5 comes from the cheaper cache read, so redo the sum whenever a model's read price changes.

**Thinking in these sessions.** The Claude Sonnet 5.5 and Claude Sonnet 5 requests set no thinking option, which left thinking at the model's default, and it appeared on only some requests. Claude Sonnet 5.5 thought in 38% of them. Claude Sonnet 5 thought in 41 of 121 with caching off and 40 of 120 with caching on, nearly equal rates. Claude Opus 5.5, at its default `medium` effort, used thinking in 79% of requests.